**Opus 5.5 vs. Opus 5.6 for compaction + preserved thinking: same platform coverage?**

No, the older one reaches further. For this beta feature, which lets thinking blocks in turns kept after an API-written summary remain valid, Claude Opus 5.5 appears on every platform that offers it.

Claude Opus 5.6 has two gaps: Amazon Bedrock and Microsoft Foundry (hosted on Azure) don't list it. You can use Claude Opus 5.6 on the Claude API, Claude Models on Google Cloud (Google managed), Microsoft Foundry (hosted on Anthropic) and Claude Platform on AWS. If your deployment touches Bedrock or Azure-hosted Foundry and needs an Opus model, Claude Opus 5.5 is the listed one. Either way, access is through the Messages API with the `compact-2026-09-04` beta header.